**Zoom plugin: the OAuth "Common Errors" page**

`common-errors.md` is a short troubleshooting page in the OAuth skill of the Zoom plugin, a partner-built Claude plugin for planning, building and debugging Zoom integrations. It sits at `partner-built/zoom-plugin/skills/oauth/troubleshooting/common-errors.md` in Anthropic's knowledge-work-plugins repository on GitHub. The page gives the range of common Zoom OAuth error codes in one line: "Common OAuth error codes: 4700-4741". It does not explain individual codes itself. For the complete error reference it links to `../references/oauth-errors.md`, the `oauth-errors.md` file in the OAuth skill's `references` folder.